Modern Minimalist, a grayscale theme in the theme-factory skill of Anthropic's anthropics/skills GitHub repository, comes with a list of recommended uses. Under the heading "Best Used For", its theme file names five kinds of work: tech presentations, architecture portfolios, design showcases, modern business proposals and data visualization. The file is `skills/theme-factory/themes/modern-minimalist.md`.